Every quarter, the founder of a farm-equipment telemetry company shares her screen while a senior developer dictates security sign-offs for her to enter in claude.ai. She'd like him to do it himself, but she doesn't want to promote him to Owner or let him shut the page down.

A custom role solves this for the Security posture page. Go to the Roles settings page under **Organization settings** (`https://claude.ai/admin-settings/roles`), where custom roles are set up and assigned to groups. On the role's **Admin permissions** tab, set the **Security posture** row to **Can manage**, then assign the role to his group.

He can then see the page, attest, and clear attestations, but he cannot turn it off and on. His role type on the Members page must be **Custom**. The row is not available on a HIPAA-ready Enterprise plan, and Security posture must be available to the organization.